Before a quarterly planning meeting, the CTO of a construction-estimating company asks how settled the technology is behind a proposal to have contractors pay for their own Claude usage. She wants to know whether the team can integrate once and stop watching it.

The proposal relies on Linked billing, a feature of Claude Platform OAuth through which customers pay from their own Claude organization. Claude Platform OAuth is a Beta Service, meaning prerelease software. Anthropic provides it under the company's agreement with Anthropic, such as the Commercial Terms of Service, together with the Service Specific Terms.

Two warnings belong in her plan. Endpoints, parameters, and behavior can change while the beta runs, so the integration may need updates. The service also might not be suitable for production use, which the team has to weigh before moving contractors' billing onto it.